**What deleting a permission policy line does to an agent's toolset**

Removing a policy line once had no immediate effect: the old policy held until some later edit to `tools` reset it, and the plan did not mention the reset. Now an absent `permission_policy` is planned as the default, which is `always_ask` for `mcp_toolset` and `always_allow` for `agent_toolset_20260401`. Tools named in `configs` take their toolset's `default_config` policy; if `configs` itself is omitted, its tools are unaffected. This applies to `anthropic_beta_agent` from Anthropic Terraform provider 0.2.0, released 2026-12-15.